Tomás, a support engineer, is asked to look up a dream that a teammate archived last month. He calls the Claude API's beta List Dreams endpoint, `GET /v1/dreams`, scrolls through everything it returns, and concludes the dream was lost.

It is hidden by a default. List Dreams skips archived dreams unless the optional boolean query parameter `include_archived` is `true`, and its default value is `false`. Adding the parameter brings archived dreams back into the results:

```bash
curl "https://api.anthropic.com/v1/dreams?include_archived=true" \
    -H 'anthropic-version: 2026-10-21' \
    -H 'anthropic-beta: dreaming-2026-04-21' \
    -H "Authorization: Bearer $ANTHROPIC_API_KEY"
```

For a view of only unarchived dreams, Tomás can simply omit the parameter.